A team already runs a Model Context Protocol (MCP) server that offers several tools, and it wants to call those tools through the Claude API. Writing an MCP client is a step the team can skip. The Messages API can connect to MCP servers directly through a feature that supports tool calling, among other things. That feature, offered in beta, is the MCP connector.